When a user says "I need to set up a project workspace", they are describing an outcome rather than naming a tool. A skill designed for that request takes care of the tools itself, deciding which MCP calls to make to connected services and putting them in the correct order. In "The Complete Guide to Building Skills for Claude", Anthropic labels this design problem-first, one of two framings alongside tool-first.